A create-session response in the Claude Managed Agents beta can show an `agent` object whose system prompt or tools differ from the stored agent's, even though `id` and `version` match that agent. This mix is by design. The settings displayed are those in effect after per-session overrides, and the identifiers are kept so that a developer can find the base agent. The stored agent and its versions were not changed. Sessions look like this when created with the `agent_with_overrides` form.